Lena's finance dashboard has a function that fetches share prices. She described it in a paragraph of her prompt and now parses free text to guess which company was meant.

A client tool definition in the `tools` array of the Claude Messages API (beta `POST /v1/messages`) states this formally. A client tool is one her own code runs. Each definition has a `name`, a `description`, and an `input_schema`. The description is optional but strongly recommended. The `input_schema` is a JSON Schema (draft 2020-12) for the `input` shape that the model produces in `tool_use` content blocks, so Lena reads the `ticker` field directly.

```json
[
  {
    "name": "get_stock_price",
    "description": "Get the current stock price for a given ticker symbol.",
    "input_schema": {
      "type": "object",
      "properties": {
        "ticker": {
          "type": "string",
          "description": "The stock ticker symbol, e.g. AAPL for Apple Inc."
        }
      },
      "required": ["ticker"]
    }
  }
]
```